# Worked example: a 404 from Claude Mythos 5.1 under Legacy ZDR

A team's organization has a legacy zero data retention (Legacy ZDR) arrangement and two workspaces, the default one and one named `research`. A Claude API request to Claude Mythos 5.1 comes back as a 404 `not_found_error`.

**Interpreting the status.** Claude Mythos 5.1 is a Covered Model, so it needs 30-day retention unless the organization qualifies to use it with zero data retention. Under Legacy ZDR, Claude Mythos 5.2, 5.1, and 5 are unavailable without Anthropic's express authorization, and this team has none. Those Mythos models signal a retention shortfall with a 404, where other Covered Models such as Claude Opus 5.6 return a 400.

**Ruling out the other cause.** A 404 might equally mean that the organization lacks access to the model. The team asks its Anthropic account team, which confirms access, and only then touches retention.

**Picking a workspace.** The team chooses `research`, since retention in the default workspace can also capture requests from people who didn't select a workspace. All `research` requests will fall under 30-day retention, whichever model they target. The default workspace keeps Legacy ZDR.

**Changing the setting.** On the Claude Console Data retention page, `platform.claude.com/data-controls/retention`, a team member selects `research` in the dropdown, chooses **Standard data retention**, and clicks **Save**. (The label is **Anthropic managed** in some organizations, including those approved for Enterprise Frontier Safeguards.) A dialog box presents the workspace's retention terms, and the change takes effect only upon acceptance.

**Confirming.** After a reload, the page shows **Standard data retention** selected, and the Claude Mythos 5.1 request from `research` succeeds.